Three values fill in the URL when a Claude Managed Agents credential vault is fetched through Google Cloud: the project, the workspace ID and the vault ID. The project follows `/v1/projects/`, the location segment is `locations/global`, the workspace ID follows `/workspaces/`, and the vault ID comes last.

```
https://claude.googleapis.com/v1/projects/$ANTHROPIC_GOOGLE_CLOUD_PROJECT/locations/global/workspaces/$ANTHROPIC_GOOGLE_CLOUD_WORKSPACE_ID/invoke/v1/vaults/$VAULT_ID
```

That address is the beta Retrieve a Vault endpoint on Google Cloud (Anthropic managed).